**Public form submissions and a tool that writes files**

Anyone can type anything into a public feedback form. If an agent on Claude Managed Agents (beta) reads those submissions and can also save files, check how that tool is approved, because the submissions are untrusted input. File writing, command execution and record changes are the three capabilities that such an agent must not hold under `always_allow`, a value of each tool's `permission_policy`. Go through the credentials available to the agent during that reading as well as its tools.